**The Zoom Scribe docs show JSON for fast mode, so my server has to take JSON too, correct?**

No. According to the Samples Validation reference in the Scribe skill of the Zoom plugin for Claude, Zoom's official `scribe-quickstart` confirms that Scribe's fast mode can be proxied as multipart upload handling on your own server, even though the docs show JSON examples. Your proxy can therefore accept uploads as multipart requests.

For handling those uploads, the reference notes from the sample that `multer` memory storage is enough for a small fast-mode demo. That statement is limited to a small demo and makes no claim about larger or production workloads.